# First-week questions about Anthropic's organization endpoints

**Can a script add teammates and workspaces?**
Yes. That is the job of the Admin API, whose paths all begin with `https://api.anthropic.com/v1/organizations/`. Its subject is the Anthropic organization itself: members and their roles, invites, workspaces and workspace members, API keys, rate limit reports, usage and cost reports, service accounts, workload identity federation (WIF) and customer-managed encryption keys (CMEK). It sends no messages.

**Is there a separate package to install?**
No. Every Anthropic SDK carries the Admin API in releases from August 26, 2026 on, under `client.beta.organization`. In the `ant` CLI, the commands sit under `ant beta:organization`. An SDK version pinned before that date needs an upgrade first.

**Our product has its own end customers. Are their records managed here?**
They belong elsewhere. User profiles for end customers are handled by a separate API, User Profiles, and not by the Admin API. The "members" that the Admin API manages are the members of the Anthropic organization and its workspaces.

**The application already has an API key. Will it do?**
Not if the key is scoped to a workspace. Workspace-scoped API keys do not work on the Admin API endpoints, with a single exception: `GET /v1/organizations/me` accepts them. A successful call to that one path therefore says nothing about access to the others.

**Could the application switch to an admin credential and use it for everything?**
That fails in the opposite direction. An Admin API key (the kind that starts with `sk-ant-admin`) does not work on the Messages API, and neither does an OAuth token whose only scope is `org:admin`. Neither credential can send a message on the application's behalf.